How do you tell that a login worked before any prompt has been sent? A developer on a community garden plot-booking app faces that question while connecting GitHub Actions to the Claude API. She has the response from the token trade in front of her and wants to know which fields matter.

The trade is the token exchange of Workload Identity Federation (WIF), where a workflow presents GitHub's signed identity token and receives a short-lived Anthropic access token. A successful exchange returns two values to check:

- `access_token`, a string that starts with `sk-ant-oat01-`. The CI job calls the Claude API with it.
- `expires_in`, the token's lifetime expressed in seconds.

If both are present, the setup works. A denied exchange looks different: it returns a `401` `authentication_error` with the message `Authentication failed`.